The cold-start-interview skill of Anthropic's privacy-legal plugin (claude-for-legal) names three sections of the practice profile that people adjust most. The first is the data processing agreement (DPA) playbook, which changes as a team negotiates more and hardens its positions. The second is the regulatory footprint, which changes as the company enters new markets. The third is the data subject access request (DSAR) response timing and systems list, which changes as the data landscape changes.